"This application is not allowed by your administrator" is an error that can appear when installing Claude for Google Workspace, the beta Claude sidebar for Google Docs, Sheets, and Slides. It means your Google Workspace organization blocks Marketplace apps that are not on its allowlist. The block is a Google setting. To clear it, ask your Workspace admin either to allowlist Claude or to admin-install it.